**Briefing: Tools and Widgets of the Tomorrow.io Weather MCP App**

*What it is.* The Tomorrow.io Weather MCP App is a Claude marketplace listing whose output is a set of interactive widgets, visual displays shown within a Claude conversation.

*Tools.* The app exposes nine tools, all sharing the prefix `tio_mcp_apps_`:

```
tio_mcp_apps_list_widgets
tio_mcp_apps_show_aqi_6
tio_mcp_apps_show_aqi_mini
tio_mcp_apps_show_aqi_pollen
tio_mcp_apps_show_aqi_pollutant
tio_mcp_apps_show_current_6
tio_mcp_apps_show_fire
tio_mcp_apps_show_summary
tio_mcp_apps_show_upcoming
```

Eight of the names begin with `tio_mcp_apps_show_`, and the ninth is `tio_mcp_apps_list_widgets`.

*Widgets.* Users see eight of them: Weather Forecast, Weather Summary, Multi-Location Weather, Air Quality Index (AQI), Multi-Location Air Quality, Pollen Forecast, Pollutant Breakdown, and Fire Risk Index. As one illustration of how detailed they get, Pollutant Breakdown reports concentrations of six pollutants, PM2.5, PM10, O₃, NO₂, CO, and SO₂.

*How people reach them.* The listing's instruction to users is to just ask. A request in natural language, such as "Compare air quality in LA and Beijing", "Is there wildfire risk near me?", or "What's the weather in Tokyo?", is what it describes, and it says that Claude then renders the appropriate widget automatically.